A valid request to a `/v1/claude_code/routines/` URL starts a run, so the token sent there is one you leave untested while auditing a `limited` sandbox in Claude Managed Agents (beta). The same token is also an exception to trust. Even if its owner is on your trusted organizations list, which normally lets another organization's keys work in your sandboxes, it is treated as another organization's key, and calls that trigger that organization's routine must leave the sandbox. This credential is a Claude Code routine token.